**Reading the request ID while streaming from Claude in Python**

A live sports-commentary widget prints Claude's words as they arrive, then tries to log the call's ID from the assembled final message. That last line crashes with `AttributeError`, although the same line works for the widget's ordinary calls.

In the Anthropic Python SDK, `_request_id` must be read on the top-level object. On a nested object, or on a message built from a stream, reading it raises `AttributeError`. Inside a `with client.messages.stream(...) as stream` block, the ID is on the stream itself, as `stream.request_id` with no leading underscore:

```python
from anthropic import Anthropic

client = Anthropic()

with client.messages.stream(
    max_tokens=1024,
    messages=[{"role": "user", "content": "Describe the winning goal."}],
    model="claude-opus-5-6",
) as stream:
    for text in stream.text_stream:
        print(text, end="", flush=True)
    print()
    print(stream.request_id)
```

The widget's non-streaming `client.messages.create()` calls keep using `message._request_id`. A request ID is what to include when reporting a request to Anthropic.